`mcp-modernize` is a skill included in the Unbounce Landing Page Builder plugin for Claude. It takes an imported Unbounce Classic page variant, one that is absolutely positioned, and rewrites it as clean responsive HTML through Unbounce MCP. The marketplace description says to use it when a user asks to modernize a page or to make a page responsive, among other requests.